Before any SDK snippet goes into a web or mobile host app, a Zoom Virtual Agent integration begins by provisioning two things: the bot flow and the campaign/entry configuration. The snippet is embedded next, and it is given three pieces of runtime config, namely `apikey`, `env` and user context. These are steps one and two in the lifecycle that the partner-built Zoom plugin's virtual-agent skill sets out for Claude.